**Starting from zero tools instead of eight**

How does an agent that only needs to read files end up able to run shell commands? In Claude Managed Agents (beta), adding the agent toolset with no further settings turns on every one of its eight built-in tools. The recommended practice is to switch them all off and list the few that the job requires. Each wanted tool gets an entry by name in `configs`, and the off switch is `default_config.enabled` set to `false` (`defaultConfig.enabled` in Java and PHP, `DefaultConfig.Enabled` in C# and Go). In Python:

```python
tools = [
    {
        "type": "agent_toolset_20260401",
        "default_config": {"enabled": False},
        "configs": [
            {"name": "read", "enabled": True},
            {"name": "glob", "enabled": True},
        ],
    }
]
```